**SNOMED CT in Claude: the SNOMED CT Terminology connector**

SNOMED CT is a clinical terminology. The Claude marketplace listing for the SNOMED CT Terminology connector describes it as "the world's most comprehensive clinical terminology" and says that it is used in electronic health records across more than 80 countries. SNOMED International owns the terminology, and the same organization builds and maintains the connector.

The connector gives Claude direct access to SNOMED CT through SNOMED International's terminology server. Its purpose is summed up in one line on the marketplace: "Search, validate, and expand SNOMED CT concepts, directly from SNOMED International."

Four kinds of work on individual concepts are covered. Claude can look up a concept from either its code or its name. It can validate a code, which means confirming both that the code exists and that it is active. It can test subsumption between concepts, that is, whether one concept falls under another. It can also navigate the hierarchy in which concepts are arranged, retrieving ancestors, children or descendants.

SNOMED CT exists in several editions, and the connector is not tied to one of them. It works across all editions that are available on the connected backend, so the set that Claude can reach depends on that backend. The International, US and Australian editions are named among those it works with.